`client.files.upload`, `client.files.list` and `client.files.delete` in the TypeScript SDK perform the Claude Files API's file operations, and those three operations are free. Charges begin when a file's content is used in a message: the Messages API bills that content as input tokens. Storing a report through the Files API thus saves repeated uploads, but it does not make the report's content free for Claude to read.